`FetchJWTSVID` is the go-spiffe method that asks the SPIFFE Workload API for a JWT-SVID, the signed token that carries a workload's SPIFFE ID. In a Go program that calls the Claude API through Workload Identity Federation, it sits inside a token provider function, which removes the need for spiffe-helper. The source comes from the `github.com/spiffe/go-spiffe/v2/workloadapi` package and the parameters from `github.com/spiffe/go-spiffe/v2/svid/jwtsvid`. `Marshal()` supplies the string that the provider returns.

```go
source, err := workloadapi.NewJWTSource(ctx)
if err != nil {
	panic(err)
}
defer source.Close()

fetchJWTSVID := func(ctx context.Context) (string, error) {
	svid, err := source.FetchJWTSVID(ctx, jwtsvid.Params{Audience: "https://api.anthropic.com"})
	if err != nil {
		return "", err
	}
	return svid.Marshal(), nil
}
```